Dmitri deployed managed settings for Claude Code to every laptop at a health insurer, starting from the `settings-hipaa.json` example. His Claude Enterprise organization has the unified HIPAA configuration, and an Owner has since turned on **Cloud sessions** and **Remote Control**. Developers report that Remote Control still doesn't work for them.

The example file sets `disableRemoteControl` to `true`, and Dmitri's copy kept that key. To allow Remote Control, he removes `disableRemoteControl` from the managed settings. He also looks at server-managed settings: if the key was copied there, it has to be removed there as well.

One step remains once the setup is finished. Dmitri asks developers to restart Claude Code so that it picks up the changes.